**Plotly Cloud: building Dash apps from a conversation**

Plotly Cloud is one of the plugins listed in the Claude marketplace, at claude.com/marketplace/plugins/plotly-cloud. Its purpose, in the words of the listing, is to "Build and deploy Plotly Dash apps to Plotly Cloud from a conversation with Claude." The name refers to two things at once: the plugin that a person adds to Claude, and the place where the finished apps are deployed. The apps themselves are Dash apps, which the listing describes as interactive data apps.

Three activities fall within the plugin's stated scope: creating an app, deploying it, and managing it. According to the listing, Claude can do all three without the user leaving the chat.

The work is divided between the person and Claude. The person supplies a description of the dashboard or data app they want. From there, the listing says, Claude handles three steps in order. It writes the code, it deploys that code to Plotly Cloud, and it returns a live URL. That URL is the result the user receives, and the listing claims it can be opened and shared in seconds. On this account, a described dashboard becomes a deployed app with an address of its own, and the request, the code and the deployment all belong to the same conversation.